# Briefing: Claude Mythos 5.2 in AWS GovCloud (US)

**What happened.** On November 30, 2026, Anthropic announced that verified U.S. public sector security teams can use three Claude models for cyber defense through Amazon Bedrock in AWS GovCloud (US): Claude Mythos 5.2, Claude Opus 5.5 and Claude Sonnet 5.5.

**What was new.** The announcement marked two firsts, both concerning Claude Mythos, which Anthropic calls its most advanced cybersecurity model.

1. Claude Mythos had not been available in AWS GovCloud (US) before this announcement.
2. According to Anthropic, AWS GovCloud (US) is the first region where approved customers can use Mythos with workloads subject to ITAR.

Both points carry a condition. The models are offered for this work to *verified* teams, and the ITAR point applies to *approved* customers.

**What AWS said.** Alex Martinez, Director of Global Government Solutions Architecture at AWS, described the release as a response to what government customers had asked for:

> "Government security teams have told us they want frontier AI for cyber defense without giving up the controls their missions require. With Claude Mythos 5.2 in AWS GovCloud (US), verified defenders can find and fix vulnerabilities faster, on infrastructure built for ITAR workloads and operated by U.S. citizens."

Martinez's statement names two properties of the infrastructure, that it was built for ITAR workloads and that U.S. citizens operate it, and it ties the speed benefit to verified defenders.